A 19% improvement in documentation generation, measured by chrF score (a metric that evaluates text similarity and quality), is one of the headline numbers in an Anthropic customer case study. It describes how far Claude, in an unnamed model version, outperformed an unnamed popular frontier LLM. The number comes from the internal benchmarks of the IDE maker JetBrains.